A school district's developer, Nia, has a backlog of layout requests in Visual Studio: a new attendance sheet and changes to three existing grade reports, all built with DevExpress. She would like a specialised assistant in Claude dedicated to report layouts.

The Dx Reporting plugin in the Claude marketplace includes an agent for that purpose, named DevExpress Report Designer Expert. The listing describes it as an expert agent for creating and modifying DevExpress XtraReport layouts in Visual Studio and JetBrains Rider. It works with `.Designer.cs` files and with the Report Designer surface. Her new attendance sheet is a case of creating a layout, and the grade report changes are cases of modifying one. Nia obtains the agent by adding the plugin with "Add to Claude" at claude.com/marketplace/plugins/dx-reporting.